**Turning off feedback in the Workbench**

Switching off feedback in Anthropic's Workbench requires the Org Admin role, because nobody else has access to the relevant control. An Org Admin does it by navigating to Settings -> Privacy. This path differs from the one on Claude Team and Enterprise plans, where a Primary Owner or Owner blocks thumbs up/down feedback with the Rate chats setting under Organization settings > Data and Privacy.